An indie game studio wants an agent that prepares releases. It has to launch the build script, update the patch notes file, remember which bugs it already checked, play through the desktop launcher and confirm that the store page loads.

Each job matches one of the Claude API's Anthropic-schema tools, for which Anthropic publishes the schema:

- `bash` runs shell commands, which covers the build script.
- `text_editor` edits files, such as the patch notes.
- `memory` manages scratchpad memory for the list of checked bugs.
- `computer` controls a desktop, where the launcher runs.
- `browser` controls a browser for the store page.

All five are client-executed, so the studio's application handles execution and Anthropic does not. When a response contains a `tool_use` block for one of them, the studio's code performs the operation and returns the output in a `tool_result` block.